**What the Usage and Cost Analytics API counts for Linked billing**

For apps on Linked billing, part of Claude Platform OAuth (a Beta Service), the Usage and Cost Analytics API reports usage for each user profile, the record in your organization that you created to link a customer. A back end calls it with an Admin API credential. Its counting matches the User profiles page in the Claude Console: requests that you pay for and requests that your customer pays for are both included.